**What survives when an attestation lapses mid-refusal**

Both the attestation and its comment stay in Anthropic's storage after the attestation reaches its end date, even if a save was refused and your question about it is still unanswered. The refusal survives too: passing the date does not lift it. What does not survive is the attestation's time in effect, because waiting gives no extension. This is how end dates work under a comment-related refusal on the Security posture page in claude.ai.